An equity analyst covering healthcare stocks needs to narrow a long list of medicines under development. She wants to see only those from certain developers, in one disease area, at a particular stage, and working through a particular biological route.

The AdisInsight connector for Claude, powered by Springer Nature, supports this kind of filtering. A drug pipeline is the set of drugs being developed, and the connector lets users search and explore pipelines by developer, therapeutic area, development phase, mechanism of action, and 40+ parameters.

Each of her criteria matches one of the named dimensions. The company is the developer, the disease area is the therapeutic area, the stage is the development phase, and the biological route is the mechanism of action. Among the connector's tools, `search_drugs` and `get_drug` are the ones named for drugs.